**I'm drafting `autoMode.environment` for our platform team's Claude Code rollout. What belongs in a thorough one?**

Describe your infrastructure to the auto mode classifier in prose, including these items:

- Your company name and Claude Code's main use, such as software development, infrastructure automation, or data engineering.
- Every GitHub, GitLab, or Bitbucket org your developers push to.
- Bucket names or prefixes that Claude should be able to read from and write to.
- Internal hostnames, such as `*.internal.example.com`.
- Key internal services: CI, artifact registries, internal package indexes, and incident tooling.
- Additional context that changes what counts as risky, such as regulated-industry constraints, multi-tenant infrastructure, or compliance requirements, where they apply.

A full version also names your internal package registry, sensitive data locations, production targets, and protected IaC scopes.